Monthly API credits, which are included with the Claude Max and Ultra plans, are a different thing from usage credits. Usage credits are the pay-as-you-go balance that lets Pro, Max, and Ultra subscribers keep using Claude after reaching their included usage limits. The two are kept separate, and the monthly API credits don't apply to usage credits in Claude, Claude Code, or Claude Cowork.